# Postmortem Exercise: Incomplete Text Saved from a Message Batch (Anthropic Rust SDK)

**Scenario.** A Rust job used the Claude API's Message Batches API to generate product descriptions in bulk. Editors later found some descriptions unfinished and others missing with no logged explanation.

**Cause one.** The job saved text from every `MessageBatchResult::Succeeded` value. That variant can still hold a message that was refused or cut off, and the job never looked at `stop_reason`, the field that says why the message stopped.

**Cause two.** All other outcomes fell into an arm that did nothing, so errored, canceled and expired requests left no trace.

**Corrected reader.** Once the batch has ended, `results` is read one line at a time, and each line supplies a `custom_id` and a `result`.

```rust
let batches = client.messages().batches();
let mut results = batches.results(&batch.id).await?;
while let Some(line) = results.try_next().await? {
    let id = line.custom_id;
    match line.result {
        MessageBatchResult::Succeeded(result) => match &result.message.stop_reason {
            Some(StopReason::EndTurn) => println!("[{id}] {}", result.message.text()),
            other => eprintln!("[{id}] Stopped: {other:?}"),
        },
        MessageBatchResult::Errored(result) => {
            eprintln!("[{id}] {:?}", anthropic::ErrorEvent::from(&result.error).kind());
        }
        other => eprintln!("[{id}] {}", other.kind()),
    }
}
```

**What each arm now does.**

- Text is accepted only when the stop reason is `Some(StopReason::EndTurn)`. Any other value is logged beside the request's ID.
- An `Errored` result has its `result.error` converted with `anthropic::ErrorEvent::from`, and `.kind()` on that event identifies the kind of error.
- The final arm catches canceled and expired requests and prints `other.kind()` to tell them apart.